Questions about events of August 2026 fall inside the period that Claude Opus 5.6 and Claude Sonnet 5.6 know most extensively and reliably, since that period extends through Oct 2026. The same questions fall after the corresponding date for Claude Fable 5.2 and Claude Haiku 5.5, which is Jun 2026, and after the May 2026 date for Claude Opus 5, whose training data cutoff is May 2026 too. The date being compared across these models is the reliable knowledge cutoff.